**I figured that letting Claude keep working during a long job meant changing my tool's definition. I'm using Go. Which field do I add to the tool?**

None. With async tools on the Claude Messages API, the tool's definition stays as it is. What changes is how you answer the call: set `Status: anthropic.ToolResultBlockParamStatusRunning` on an `anthropic.ToolResultBlockParam`, and send another result for the same call later.

You do add one entry to `tools`, the wait tool, which Claude calls when it has nothing else to do or say until a result arrives. In the Go SDK, the entry reads:

```go
{OfWaitTool20261101: &anthropic.WaitTool20261101Param{MaxWaitSeconds: anthropic.Int(600)}}
```

Give the client 10 retries as well, so a short API overload is less likely to end the loop while a job runs:

```go
client := anthropic.NewClient(option.WithMaxRetries(10))
```